Picking out the moments when a person at Anthropic accessed an organization's data means separating those entries from everything else in the Compliance API Activity Feed, such as the organization's own API calls and admin actions. A type filter does this. Send a GET request to `https://api.anthropic.com/v1/compliance/activities` and set `activity_types[]` to the value that Access Transparency uses for human access by Anthropic personnel. That value is `anthropic_access`, so the full parameter reads `activity_types[]=anthropic_access`.